The Messages API, which provides direct prompting access to Claude models, has stable status on each of these platforms:

- Claude API
- Amazon Bedrock
- Amazon Bedrock (bedrock-runtime)
- Claude Platform on AWS
- Claude Models on Google Cloud (Anthropic managed)
- Claude Models on Google Cloud (Google managed)
- Microsoft Foundry

None of these seven lists the Messages API itself as a beta.